Hardcoded credentials are one of the deprecated patterns flagged in the Team Chat samples reference of the Zoom plugin for Claude. The reference warns that some of Zoom's sample chatbots may use deprecated patterns, and it marks a client ID written directly in code as "Don't Use". The replacement reads the value from an environment variable.

```javascript
// Old: hardcoded credentials
const CLIENT_ID = 'abc123';
```

```javascript
// New: environment variables
const CLIENT_ID = process.env.ZOOM_CLIENT_ID;
```